**Q: If a teammate turns on my sub-agent but skips the tool categories I declared for it, the workshop run will abort, right?**

It won't abort over that. In Anthropic's Agent SDK workshop (anthropics/agent-sdk-workshop, Python), `SUBAGENT_REQUIRES` is an optional dict where you list the tool categories a sub-agent needs to be useful. When a sub-agent has categories listed there and someone enables it without them, the runner prints a warning. That warning is non-fatal and serves only as a heads-up, so it does not block the run.

Your teammate should treat the message as a cue to enable the missing categories, since you listed them as what the sub-agent depends on.